**Q: I'm new to SSH sessions in Claude Desktop. Is there ever a reason to leave my computer on, given that the work happens on the server?**

Yes. The Claude Code engine runs on the SSH host, but some tool calls need an answer from Claude Desktop on your device, and those wait or fail while it is disconnected. They include file reads, searches, and edits when your administrator has set `allowedWorkspaceFolders` (unless the engine checks the path itself), tools that `builtinToolPolicy` sets to `ask` by bare name, and tools from MCP servers that run on your device.

If your task depends on calls like these, keep the device awake and connected until the task is done.